**Why one Claude skill can give different output in Cowork and Excel**

Detailed data breakdowns in Excel and a Word document in Cowork can both come from the same research skill. Results also may not be equally good everywhere, since a given skill (a set of workflows and knowledge for Claude) may suit one app better than another. When you have allowed Claude to work across apps, it can orchestrate a different app to apply the skill. All of this follows from Claude adapting skills to the surface it's in.